For the best results from Claude on a Simplified Chinese document, send the Chinese characters themselves. A version respelled in the Latin alphabet is a transliteration, and it is the less suitable form to submit. The same holds for other languages with their own writing systems, such as Korean or Bengali. Among Anthropic's multilingual best practices, this one is called using native scripts.